**Q: So my Claude Code skill pulls in dynamic context by running a shell command, and in one particular folder it just won't. It mutters something about git and things that "may not be yours." What's it checking?**

Claude Code runs permission checks on the shell commands that such a skill injects. It can refuse with a message beginning ``Couldn't run `<command>` for <name>``, followed by one of two reasons:

- `This folder or one above it looks like a bare git repository that may not be yours`
- `A file named HEAD or .git in this folder or one above it may not be yours`

Both reasons extend beyond the current directory, so inspect the parent folders as well as the one you're working in.